**Bug bounty rules for claude-tag-plugins are spelled out in the repo's SECURITY.md, correct?**

No, the file only points to them. According to the security policy in SECURITY.md of the anthropics/claude-tag-plugins repository, Anthropic's Bug Bounty Program Guidelines are defined on its HackerOne program page at https://hackerone.com/anthropic. The policy's "Anthropic Bug Bounty" heading is followed by a single sentence with that link, so the guidelines themselves have to be read on HackerOne.

Two different HackerOne links appear in that policy. The program page at hackerone.com/anthropic is where the Bug Bounty Program Guidelines are defined, and a separate submission form is where Anthropic asks that validated vulnerabilities in the repository's functionality be reported. HackerOne is also where Anthropic's security program is managed.